Field technicians request elevator-maintenance checklists from Claude through a gateway with an unreliable uplink. The developer wants network trouble to show "reconnecting" and to stay separate from errors that the Claude API returns. In the Java SDK, `AnthropicIoException` covers three cases: a connection failure, a client timeout (the SDK stopped waiting), and a connection that drops in mid-stream.

Ruby's `APIConnectionError` covers the same three, and `APITimeoutError` isolates the client timeout when rescued first. PHP is narrower: `APIConnectionException` handles a failure before a response arrives or a client timeout, but not a mid-stream drop. There, the drop raises the HTTP client's own exception or no error, so PHP code checks for a `message_stop` event.